**"Not assessed" entries in a plugin scan**

A clone failure, an oversized plugin, an error, a timeout, or a reply that isn't exactly a verdict all produce the label "not assessed". Under `fail-on-findings`, that label fails the step instead of letting the entry pass unreviewed. Raw model output never reaches the log, which gets only a short redacted diagnostic. For entries that are reviewed, the JSON verdict is stripped of credential-shaped strings and turned into line-numbered annotations on `marketplace.json` (`::warning`, or `::error` with `fail-on-findings`), plus a summary table showing passes/violations and network-calls/software-install flags. This reporting comes from scan-plugins in anthropics/claude-plugins-community.